The `--access-token` flag, passed to `ant auth print-credentials`, makes the `ant` CLI print an access token for the Claude API. The token is the one belonging to the CLI's active profile. HTTP clients other than `ant`, such as `curl`, can then present it as a bearer token in the `Authorization` header of their requests.

```bash
ant auth print-credentials --access-token
```